Verifying cache hits on the Claude API means reading usage data, which reports the cache reads that really took place. Code review is the wrong tool for this check, because it shows what the code intends and not what the prompt cache did. When usage shows cache reads dropping and no cause is visible, cache diagnostics is the next step: it shows what changed.